**Q: I'm running the Claude Cookbook's background-summary chat class with `min_tokens_between_updates` at 2000. My chat just passed 2,000 tokens and no summary appeared. Did I break something?**

Nothing is broken. In `InstantCompactingChatSession`, from the Claude Cookbook recipe "Session memory compaction" (Anthropic Python SDK), `min_tokens_between_updates` (default 2000) is the number of new tokens needed to trigger an update of the session memory, the conversation summary. It only applies after the initial memory has been created. The first summary is controlled by `min_tokens_to_init` (default 7500), and until it exists the update check returns `False`:

```python
def _should_update_memory(self) -> bool:
    if self.session_memory is None:
        return False
    tokens_since = self.current_context_window_tokens - self.tokens_at_last_update
    return tokens_since >= self.min_tokens_between_updates
```